**Storage and scaling gaps in the claude-cookbooks Kubernetes tier**

Tier 3 of the Claude Agent SDK hosting example in Anthropic's claude-cookbooks repository runs each session in its own Kubernetes pod behind a gateway. It does not provide durable session storage, gateway autoscaling or multi-region routing. On storage, transcripts are written to `/data`, which in this tier is the pod's ephemeral filesystem. Once the pod is reaped, `/data` is gone, and the next message on that `session_id` gets a fresh pod with no history.